After several workspaces have had keys attached or the Enterprise Frontier Safeguards (EFS) beta enabled on Claude Platform on AWS, you may want a list of the places where Anthropic personnel access to covered data is being recorded. The feature behind that recording is Access Transparency. To learn which organizations and workspaces have it turned on, put the question to your Anthropic account team.